**Q: Why does Claude Code print the entire multi-line shell command when the first line is only a comment?**

That display is deliberate and dates from Claude Code 2.1.113. In that release, multi-line Bash tool commands whose first line is a comment began showing the full command in the transcript, the on-screen record of the session. Anthropic describes the change as "closing a UI-spoofing vector", that is, a way for the interface to give a misleading picture of a command. With the full text shown, you can read the lines that follow the comment as well as the comment itself. The change applies to Bash tool commands that span several lines and open with a comment.